# Template: the first message to a customer who will hold their own EFS bucket

With Enterprise Frontier Safeguards (EFS) on Claude Platform, a customer of your organization can hold their own Amazon S3 or Google Cloud Storage bucket. You register the bucket, the customer creates it along with any key, and you then link a workspace to that customer. Registration depends on details that only the customer has, so a message like this one comes first.

> Subject: Details we need for your storage bucket
>
> You will create the bucket and any encryption key yourselves. We will register the bucket with Anthropic and link a workspace to you.
>
> Please send us:
> 1. A new bucket name.
> 2. The bucket's region.
> 3. For Amazon S3, your AWS account ID. For Google Cloud Storage, both your project number and your project ID.
>
> Read the attached material before you choose a region.

**What to attach.** An Amazon S3 customer gets the supported AWS regions and the check for an AWS organization policy that blocks Anthropic. A Google Cloud Storage customer gets the supported Cloud Storage regions and the organization policies to check. Both should arrive before the customer settles on a region.

**What to do while you wait.** Review what your customer can see before you connect anything. During the EFS beta, also talk to your Anthropic account team before you attach the customer's bucket or register their key. Attaching can affect whether Transcripts and Safety Cases arrive in your organization's buckets, and that includes your own bucket.

**When you register.** Set the customer's user profile as you connect the bucket. It can't be added later, and without it other customers' data can end up there.